**Inherited an EFS integration with no bucket notes**

*Question:* The engineer who set up customer buckets for our Enterprise Frontier Safeguards (EFS) offering moved teams and left little behind. Do I have any way to locate the buckets and see what setup involved?

*Answer:* You have two tools. A platform can find customer buckets through a bucket lookup, and it can review the bucket setup files. Use the lookup to locate the buckets and the files to study the setup. While you rebuild your notes, record who holds each bucket, because duties differ. When your platform holds it, your team reviews that customer's Safety Cases. A customer holding their own bucket reviews their own cases, and you should tell them when the bucket fails its daily check, since Anthropic usually emails your organization rather than them.